`processed_at` has two states for client-sent Claude Managed Agents events such as `user.message` and `user.interrupt`. It is `null` while the event waits in the queue behind earlier ones, and it holds an ISO 8601 timestamp once the agent processes the event. As a result, the same event appears on the session stream twice, first with `null` and later with the timestamp.